When Claude calls `https://echo.<your-tunnel-domain>/mcp` in the quickstart for MCP tunnels, a Claude Platform research preview, the `echo` subdomain is mapped to the internal MCP server at `http://hello-mcp:9000`. A `routes` entry defines that mapping, beside the proxy's port 8080 listener and TLS file paths:

```yaml
listen_addr: ":8080"
tunnel_domain: abcd1234.tunnel.anthropic.com
tls:
  cert_file: /data/tls.crt
  key_file: /data/tls.key
routes:
  echo: http://hello-mcp:9000
```

The domain shown is an example value. All of these settings live in the proxy's config file, `config/mcp-proxy.yaml`.